`/install-github-app` is the Claude Code command for quick setup of the Claude Code GitHub Action, and it works only with repositories on github.com. When the repository's git remote points to gitlab.com or bitbucket.org, the command prints a notice and exits, and setup never starts. For running Claude Code from GitLab pipelines, the relevant integration is Claude Code GitLab CI/CD.